The design doc for a hotel concierge chatbot lists only one way to handle the cases that Anthropic raises about its traffic: write an HTTP poller. A reviewer asks whether there is a second option to compare it with.

There is. These cases are Safety Cases, each listing flagged messages and giving the team 7 calendar days to respond. The Safety Cases API, which is in beta and part of the Compliance API, lists, reads and responds to them over HTTP. Anthropic can also write them to a bucket in the company's own cloud account as Safety Case files, which are another way both to read a Safety Case and to respond to it.

The files use the API's field names, so one data model fits most of both. A few differences need handling, such as `schema_version`, which appears only in the file, and `organization_id`, which appears only in the API.